**Q: A colleague told me Kling 3 Pro responds well to explicit camera directions, better than Seedance does. Does QuickDesign's guidance back that up?**

It does. The QuickDesign skill for `@quickdesign/cli` says camera-motion verbs work better in Kling 3 Pro than in Seedance, where the model it compares against is Seedance 2.0 R2V. Its examples are "slowly zooms in", "pans left" and "tracking shot". The reason it gives is that Kling produces cleaner cinematic motion when explicitly directed. In the skill's prompt skeleton for Kling 3 Pro, action and motion verbs come after the scene description and before the aspect ratio line, so a product shot would be described first and a phrase like "slowly zooms in" would follow. The skill describes Kling 3 Pro overall as a cinematic motion model.